**I'm new to the Academy part of the Claude API. I assumed an `AcademyEnrollment` was a summary of everything a person has done across all of Claude Academy. Have I got that right?**

No, its scope is narrower. In the Claude API's organization Academy endpoints, an `AcademyEnrollment` object is described as "One member's record in one Claude Academy course." It pairs a single member of the organization with a single course, so it does not roll up a person's activity across several courses. A member's records in two different Claude Academy courses are two different `AcademyEnrollment` objects. These are the records that the List Academy Enrollments endpoint, `GET /v1/organizations/academy/enrollments`, lists for the organization's members, and each shows the member's progress in its course.